**Q: My understanding is that Claude Desktop's `staggered` channel only delays features, and security patches still arrive right away. True?**

No. Features and fixes, including security fixes, reach devices on `staggered` later than devices on `stable`, the default release channel. Urgent fixes may be released sooner than the usual schedule, but that isn't promised for every security fix.

The delay comes from how the channel is built. Usually once a week, Anthropic marks a tested release from `stable` as the new `staggered` release, so `staggered` devices typically trail `stable` by 7-14 days. The channel is chosen with the `releaseChannel` key, which has no effect on Linux or on Microsoft Store installs.